**Why a telemetry destination's workspace page can be empty**

An empty page of workspaces for a telemetry destination on the Claude API is the expected result when that destination's `workspaces.type` is set to `all`. Destinations of that type keep no workspace list, which leaves no entries to report. The behavior belongs to the beta organization endpoint List Telemetry Destination Workspaces, which is called with `GET /v1/organizations/telemetry_destinations/{destination_id}/workspaces`.